**Emergent: a timeline of three products**

Emergent builds autonomous coding agents with Claude. Its CEO and co-founder, Mukund Jha, summarizes the company's history in Anthropic's customer case study with the words "We've had three lives." The case study gives months without years.

1. **First life: QA testing.** Emergent began with an AI-powered quality assurance (QA) testing product. Its agents navigated web applications, understood interfaces and verified functionality.
2. **Day one of Y Combinator.** The team realized that an AI that understood applications well enough to test them could also build them, and it pivoted immediately.
3. **Second life: enterprise coding agent.** This version topped SWE (software engineering) benchmarks, but enterprise sales cycles slowed feedback to months.
4. **January: third life.** Emergent turned to consumers and packaged its agent into a web platform where anyone could start building immediately.
5. **Start of June: commercial launch.** According to the case study, Emergent reached $25M in annual recurring revenue (ARR) within 4.5 months of this launch. It enabled more than 2 million users to build applications without coding knowledge, and thousands of real businesses launched through the platform.

The Claude integration had its own schedule. Initial setup took two days, which Jha cites as the time needed to have the API running in production. Fully optimizing prompts took one week, and restructuring the entire agent architecture around Claude's capabilities took two weeks.

At the time of the case study, the next steps were mobile and desktop application capabilities in the near term. Medium-term projects included voice coding, in which users describe an application verbally while Emergent builds it in real time, and screen sharing that lets users point at problems for the agent to fix.